**Pre-built `mcp-publisher` binary for macOS and Linux**

The pre-built `mcp-publisher` binary, the official CLI for publishing Model Context Protocol (MCP) servers to the MCP Registry (in preview), installs on macOS or Linux with one command:

```bash
curl -L "https://github.com/modelcontextprotocol/registry/releases/latest/download/mcp-publisher_$(uname -s | tr '[:upper:]' '[:lower:]')_$(uname -m | sed 's/x86_64/amd64/;s/aarch64/arm64/').tar.gz" | tar xz mcp-publisher && sudo mv mcp-publisher /usr/local/bin/
```

The command builds the archive name from the lowercased OS name and the machine architecture, downloads it from the latest release, extracts `mcp-publisher`, and moves it to `/usr/local/bin/` with `sudo`.